**I want one app permanently off limits to Claude's screen control. If I block it, is it completely untouchable?**

Not completely. In Claude Desktop, open **Settings > Capabilities**, go to the **Computer use** section, and add the app to **Denied apps**. Normally, the first time Claude needs an app you see a prompt with **Allow for this session** or **Deny**. An app on the denied list is rejected without that prompt, and Claude can't interact with it directly. The limit is indirect effects: Claude may still affect a denied app through actions it takes in an app you've allowed. Keep that in mind when you approve other apps, especially ones with broad reach like terminals or Finder, which show an extra warning.